Mei leads a study group of five developers who meet over lunch. They want to understand how messages travel in the Model Context Protocol (MCP), and she would like each person to present one lesson so that the work is split evenly.

The Claude Academy course "Model Context Protocol: Advanced Topics" has a section that divides neatly for her group. "Transports and communication" holds five lessons, listed in this order:

1. JSON message types
2. The STDIO transport
3. The StreamableHTTP transport
4. StreamableHTTP in depth
5. State and the StreamableHTTP transport

Mei can give one lesson to each member and schedule the presentations in course order. Within the course, this section comes after "Core MCP features" and before "Assessment and next steps".